**Exercise: read a workflow run from its event log**

The session below uses Claude Managed Agents (beta). Its agent was asked which of 300 contracts have a change-of-control clause, and it started a workflow run, one execution of a program that runs many agents. Two events from the session's stream follow.

```json
{
  "type": "workflow_run.created",
  "id": "sevt_01abc...",
  "workflow_run_id": "wrun_01J8XkN5uT3vHpLqRfWdY2",
  "name": "Find change-of-control clauses",
  "description": "Reads each contract and lists those that have the clause.",
  "phases": [
    {
      "id": "wrph_01Kd3a1f3",
      "name": "Read the contracts",
      "description": "Reads each contract for the clause."
    },
    { "id": "wrph_01Kd3b7c9", "name": "Reconcile the findings", "description": null }
  ],
  "processed_at": "2026-10-09T14:01:45Z"
}
```

```json
{
  "type": "workflow_run.phase_started",
  "id": "sevt_01def...",
  "workflow_run_id": "wrun_01J8XkN5uT3vHpLqRfWdY2",
  "workflow_run_phase_id": "wrph_01Kd3a1f3",
  "processed_at": "2026-10-09T14:01:46Z"
}
```

**Tasks**

1. Name the phase that started.
2. Decide whether the `null` in the first event signals a fault.
3. A `session.thread_created` arrives with `workflow_run_id` set to `null`. Decide whether that thread belongs to the run.
4. Put the events of a successful run in order.

**Solutions**

1. The phase is "Read the contracts". The event identifies it by `workflow_run_phase_id`, which matches an `id` in `phases`. The API doesn't guarantee such a match, so a lookup has to tolerate a miss.
2. It signals nothing wrong. A phase's `description` is `null` when the workflow gives none.
3. It doesn't belong. A run's threads and their creation events carry the run's ID, and `null` (Python `None`, Go `""`) marks any other thread.
4. `workflow_run.created` comes first and `workflow_run.status_running` follows. Phase events then mark each phase, and each thread the run creates sends `session.thread_created`. Next, `workflow_run.status_ended` arrives with `result: {"type": "completed"}`. The agent answers, "41 of the 300 contracts have one," and `session.status_idle` arrives with `end_turn`.